Removing an attached resource from a Claude Managed Agents (beta) session takes a `DELETE` on `/v1/sessions/{session_id}/resources/{resource_id}`, the DeleteResource operation. That same URL answers `GET` for GetResource and `POST` for UpdateResource. To see everything attached, a developer drops the resource ID and sends `GET /v1/sessions/{session_id}/resources`, which is ListResources. In Python and TypeScript the matching methods under `client.beta.sessions.resources` are `delete`, `retrieve`, `update` and `list`.